When an MCP tunnel client in Claude Enterprise connects through a forward proxy, that proxy has two duties. It must let WebSocket upgrades through, and any Tenant Restrictions list on it must name the tunnel's organization. Separately, if your organization uses an IP allowlist and the egress address isn't on it, an Owner has to add the address. These are the checks to make when the tunnel client logs `HTTP 403 Forbidden`, an error that replacing the token won't clear.